**What order do the turns go in when I return tool output to Claude on the Messages API with progress updates enabled?**

The `messages` array has three entries: the user's question, Claude's first response as the assistant turn, and a user turn holding the `tool_result`. Send the assistant turn back whole, meaning the `tool_use` block together with any thinking blocks. The `tool_use_id` on the result carries the ID of the call.

```python
messages=[
    {"role": "user", "content": "Logins fail after an hour. Find out why."},
    # Claude's first response, whole, with any thinking blocks
    {"role": "assistant", "content": [
        {"type": "tool_use", "id": tool_use_id,
         "name": "read_file", "input": {"path": "auth.py"}}]},
    {"role": "user", "content": [
        {"type": "tool_result", "tool_use_id": tool_use_id,
         "content": "from session import retry  # tokens last 3600s"}]},
]
```

This Python request also needs `display` set to `"updates"` in `thinking` and the `thinking-display-updates-2026-08-18` beta.